A pet adoption matcher's speed project on the Claude API is closing, and the shelter's director needs a summary to choose from. The hand-over of a measured latency search (many speed changes weighed on an eval) sets the baseline, the two results and their ties side by side on five things:

- seconds at the chosen percentile
- the second wait, if there is one
- quality
- cost per task
- the number of full passes over the eval

Beneath each result go the shares of its kept changes, each showing what moved when that change alone was removed. If the search ended before a change was removed, the summary shows that change's own measured ratio and labels it as such. No extra run is paid for, because nothing more is billed just to fill in the report.